The maintainer of a Claude-powered podcast summarizer worries that saving her evaluation run will bloat the repository. Her transcripts contain long episode text, but she is only guessing how much space they take.

The `/claude-api build-eval` workflow in the claude-api skill replaces that guess with a measurement. Before asking what to commit, it counts files and bytes under `.claude/hillclimb/<flow>/`, the directory holding the eval's artifacts. It counts once with `traces/`, where run transcripts are kept, and once without. The runner and input files are included too, wherever in the codebase they live.

Each commit option then quotes real figures. The recommended option, without transcripts, reads "N files, ~X MB", and the option with transcripts reads "M files, ~Y MB". She can compare the two sizes and decide whether the transcripts are evidence she wants in the repo.